`@claude approvals rerun <classifier>`, the Claude Approvals command for rerunning Code Review or a custom classifier, is billed per run and not per comment. A single comment can start more than one run. This happens, for example, when `.claude/classifiers/` folders in several subdirectories each define the classifier that the comment names, and every one of those runs is billed.